Choosing vendors for MCP Enterprise-Managed Authorization means finding something to issue the Identity Assertion JWT Authorization Grant (ID-JAG) and something to accept it. Six products have documented support for accepting alone: WorkOS AuthKit, Stytch, Scalekit, Keycloak, AuthPlane and Auth0. Six more document issuing plus accepting: ThunderID, Ping Identity, Okta, Janssen Project, Descope and Athenz. A blank entry or an absent vendor proves nothing about lack of support, since only documented support is recorded in the extension's implementation table, which is incomplete.